**Isolating Claude Code's Bash commands**

Keeping the Bash commands that Claude Code runs apart from your filesystem and network is the purpose of the `sandbox` settings, which apply on macOS, Linux and WSL2. The switch that activates this Bash sandboxing is `sandbox.enabled`. A person can set either key in user or local settings, a project can set it in `.claude/settings.json`, and an organization can deploy it in managed settings.